**Q: It's only a prompt tweak. Does our shopping agent really need to go through release management?**

It does, in the view of Anthropic's guide to the anatomy of effective commerce agents (September 2026), which says the agent should be inside the release calendar. The agent is one deployment unit, so a bad change reaches every user at once. The guide gives three practices. Roll prompt and skill changes to a canary cohort, a limited group of users, first. Keep a switch that turns off one skill without a deploy. Freeze the agent ahead of peak periods in the same way other systems are frozen.